A 402-line system prompt, 12 tools and 3 hardcoded subagents describe the starting point of an agent exercise that Anthropic published in anthropics/cwc-workshops. In the invented scenario, six months of production use at an outdoor-gear retailer produced that growth. The workshop does not blame any single addition, since each one made sense when it was made; it locates the trouble in their sum. The inherited inventory-management agent is called StockPilot.